The request body is the wrong place for a user profile ID on Claude Models on Google Cloud (Google managed), even though Amazon Bedrock takes it there. To tie a request to an end customer on the Google managed platform, give the ID to the user profile argument of the latest SDK client for that platform. The client transmits the value as a header, and that header is named `anthropic-user-profile-id`.